Gareth, a graduate student writing simulation code, keeps a low-cost model as his everyday choice in Claude Code. He wants that model to ask a stronger one for help on hard decisions, and he is unsure whether his model qualifies.

The advisor tool, a deprecated Claude Code feature, does this for a set list of main models: Fable, Opus 4.6 or later, Sonnet 4.6 or later, Haiku 4.5, and Haiku 5.5. Haiku 5.5 requires Claude Code v2.1.293 or later, and Fable models require Fable access.

Gareth's main model is Haiku 4.5, which is on the list, so he can launch with:

```bash
claude --advisor opus
```

Haiku 4.5 can call an advisor but cannot act as one. If the session's main model doesn't support the advisor, Claude Code exits with an error at launch when given `--advisor`, while a background session starts without the advisor instead.